**Seeing when Claude Code obtained cloud credentials**

For targets like "aws" and "gcp", the Claude Code agent proxy takes an identity token it has minted and trades it for short-lived credentials in the organization's own cloud. The "direct" target skips that trade entirely, so there is nothing of this kind to log for it. Anyone who wants to see these trades in the Compliance API activity feed (`GET /v1/compliance/activities`) should look for events whose `type` is `ccr_agent_proxy_anthropic_oidc_token_exchanged`.